**Best overall, most convenient, cheapest**

Rather than scrolling through hundreds of flight results, a traveller using Claude can receive a shortlist of three: one rated best overall, one most convenient and one cheapest. Every pick comes with an explanation of why it was chosen. This shortlist is the fifth and final step of the flight search that the LetsFG plugin describes in its Claude marketplace listing.